Granting an extra tool to one Claude Managed Agents session (beta) means restating the agent's existing tools that should stay and adding the new one to that list. Tools left out are absent from the session, because overrides never merge with the agent's configuration. This replace-in-full rule covers the `tools` field and every other field given a value in an `agent_with_overrides` object.